Someone who is blocked from Claude Mobile apps by a custom role, and who is also able to manage roles, can lift that block on their own. The removal leaves a record, because both the audit logs and the Compliance API capture such changes. This holds on Claude Enterprise plans, the only plans where the Mobile app restriction can be applied by role.